A user profile ID, the `uprof_` value that attributes Claude API requests to one end customer, should come from your own record of the signed-in customer. It should never come from a value that the customer's client sends, because one end customer could then send requests under another's user profile. Set the ID in one shared place, such as your gateway or your API client wrapper.